The quick start of the `ncr-writeup` skill, in Anthropic's Claude for Manufacturing plugin, sets out the order of work for a nonconformance report (NCR). Claude captures the finding in structured form, cites the requirement, and scopes the suspect quantity while showing the reasoning. It then locates the parts across all five locations and recommends containment per location, ordered by urgency. Next it searches prior NCRs and CAPAs (corrective and preventive actions), drafts an escape notification if parts are at a customer, and writes the register row.